A log-analysis tool on Claude Fable 5.1 feeds whole server logs back to the model as tool results. When the conversation gets long, a home-made routine shortens the older logs to their first few lines. Each time it runs, the reasoning after the shortened log is lost.

Preserved thinking on Claude Fable 5.1 checks each `thinking` block against the earlier messages as the client sent them, so shrinking an old message is an edit. Sizing belongs at ingestion: truncate tool output, downscale images and count tokens before the first request that carries the content, then never touch it again. The rule covers tool results, documents and images alike.

For space that must be recovered later, the Claude API has server-side options. Context editing offers tool-result clearing and thinking clearing, and server-side compaction summarizes the conversation. Neither counts as an edit, so the developer can replace the routine with them.